**What status and error code do I send back when the headers on an MCP request are wrong?**

Send HTTP `400 Bad Request` with a JSON-RPC error response in the body, using code `-32020`, named `HeaderMismatch`. Both parts are MUST requirements for servers under the Model Context Protocol (MCP) Streamable HTTP transport, revision 2026-07-28, so a bare `400` with no JSON-RPC error is not enough when the server itself rejects a request for header validation failure.

`HeaderMismatch` means either that the HTTP headers do not match the corresponding values in the request body, or that required headers are missing or malformed. The number `-32020` is allocated from the sub-range that the MCP specification reserves for protocol-defined errors.